Drafting the opening instruction for his weekly clinic-supplies price check, Henrik types the calendar dates of this week. It would work perfectly once, and next week the agent would be told to look at the same old days.

The cause is how a scheduled deployment works in Claude Managed Agents. It replays the same `initial_events`, which carry the kickoff that starts the run, every time the schedule fires. A literal date written there stays fixed while the calendar moves on.

For this reason, Anthropic's launch-your-agent skill requires anything reused on a schedule to use relative dates and never a literal date. The rule covers both the kickoff text and the system prompt. The guide's example phrasings are "today" and "the last N days as of this run", so Henrik replaces his dates with "the last 7 days as of this run".